# Self-test with answers: placing and handling `search_result` blocks

These exercises concern search results on Claude Platform: content blocks of type `search_result` that supply your own passages, each with a source and title, for Claude to attribute answers to.

**Exercise 1.** A developer on Microsoft Foundry wants to send search results. Which API is the one to use, and does the model matter?

*Answer.* The Messages API, which supports the blocks for all models on Microsoft Foundry. Managed Agents has no listing for search results on that platform.

**Exercise 2.** On the Claude API, a developer using Managed Agents puts this block into a `user.message` event. What is wrong?

```json
{
  "type": "search_result",
  "source": "https://docs.company.com/faq",
  "title": "Product FAQ",
  "content": [{ "type": "text", "text": "Plans renew monthly." }],
  "citations": { "enabled": true }
}
```

*Answer.* The block is well formed, but its location is not accepted. Managed Agents takes search results solely through tool results, such as a `user.custom_tool_result` event, and never in `user.message` events.

**Exercise 3.** Complete the sentence: "Search results are eligible for zero data retention, but ..."

*Answer.* "... restrictions apply to Covered Models." The exception attaches to zero data retention.

**Exercise 4.** What is the HIPAA status of the feature?

*Answer.* Search results are eligible for HIPAA readiness.

**Exercise 5.** To which endpoint do the statuses in Exercises 3 and 4 apply?

*Answer.* They apply to `/v1/messages` with a `search_results` source, which is the one endpoint named for the data handling of this feature.